Priya supports two subsidiaries after a merger. One pushes settings to its laptops through device management, and the other wants to manage everything from a web page. She assumed she would have to learn two separate sets of settings for Claude Desktop on third-party (3P).

She only needs one. In every kind of deployment, Claude Desktop on 3P is configured with the keys in its configuration reference. Three things change between configuration on the device and the Enterprise Admin Console: where the keys are set, how they reach the app, and how their values are written.

For the first subsidiary, Priya puts the keys in an MDM (mobile device management) profile, which the app reads at launch. For the second, she sets them in the organization's settings on claude.ai, and the app downloads them when each user signs in with a work account.